**When a cache breakpoint silently does nothing**

A Claude request can carry a cache breakpoint (`"cache_control": {"type": "ephemeral"}` on a block), come back without any error, and still have nothing cached. This is what happens when the content falls below the prompt caching minimum length, which depends on the model and is 4,096 tokens for Claude Haiku 4.5. The content is just processed uncached. To detect it, inspect the response's `usage`, where `cache_creation_input_tokens` and `cache_read_input_tokens` will both show 0.